**Q: Security engineer here. If Claude is running code in a sandbox, does it need its own login, and where are our connector rules checked?**

No separate sign-in exists for the unified Claude experience on Claude Enterprise, which merges Chat and Cowork. Identity carries over: SSO (SAML/OIDC), SCIM provisioning, and tenant restrictions all apply as they do today. Connector policies are not enforced inside the sandbox. Anthropic enforces them outside it, on every remote connector call. That covers the Blocked and Needs approval policies as well as per-role restrictions, so a remote connector marked Blocked stays blocked when a conversation moves from chat into its cloud sandbox.